**Q: I switched off my formatter plugin in Claude Code a while back. Do I have to reinstall it to get it working again?**

No reinstall is needed. A disabled plugin comes back with the `claude plugin enable <plugin> [options]` command, which you run from your shell or a script, outside a Claude Code session:

```bash
claude plugin enable formatter
```

This re-enables the plugin wherever it is declared and reports the scope it detected, for example `Successfully enabled plugin: formatter (scope: project)`. The scope (`user`, `project`, or `local`) identifies the settings file the command writes to. In a terminal the success line leaves out the word `Successfully`; the word stays when stdout or stderr isn't a terminal.